Files at Henrik's engineering consultancy are tagged with Microsoft Purview sensitivity labels, and he would like a chat notification whenever a tagged file ends up as a document in a Claude project.

The Compliance API activity feed (`GET /v1/compliance/activities`) offers what he needs on the `claude_project_document_uploaded` activity. Its optional `purview_sensitivity_labels` field gives the Microsoft Purview sensitivity labels of the file that the document's text was extracted from. The value is one of `Found`, `NotApplicable`, `Unreadable` or `NotChecked`, or null.

Two cautions shape how Henrik uses it. The values come from unsigned text inside the file, which makes them a signal to alert on and not proof of how the file is classified, so his message says "reported label" and asks a person to look. The values are also not encrypted with the organization's customer-managed key, if it has one.